The support tooling at a property-management company runs several terminal commands against the Claude API: one uploads lease PDFs, another lists models, a third reads session events. When something breaks, the engineer on call routes traffic through a home-made logging proxy, unsure whether each command has its own troubleshooting option.

One flag covers all of them. In `ant`, the Claude Platform command-line tool, `--debug` is a global flag that can be added to any command. It shows exactly what the CLI sent to the API and what it received, as the full HTTP request and response with headers and body.

```bash
ant --debug files upload --file ./report.pdf
ant --debug models list
ant --debug beta:sessions:events list --session-id session_01...
```

It applies equally to resources in beta, which live under the `beta:` prefix. The trace is printed to stderr with API keys redacted.